**Comparison: three data skills in the Timebase Historian plugin**

The Timebase Historian plugin for Claude includes six skills, named `analyze-history`, `connect`, `find-tags`, `manage-tags`, `tag-naming` and `write-values`, plus a component called Historian that the plugin's marketplace listing marks as sending data to another service. Three of the skills deal with the values held in tags, and they differ in direction and scope. A tag here is a named measurement in the Timebase Historian, kept inside a dataset.

| Skill | Direction | What it covers |
|---|---|---|
| `find-tags` | Looks up | Which datasets exist, which tags are in one, what a tag measures, its units, its latest value |
| `analyze-history` | Reads and analyzes | Trends, averages, minimum and maximum, totals of running or stopped time, when something changed, comparisons between tags or periods |
| `write-values` | Writes | Manual readings, lab results, values from a file or a calculation, test data |

The line between the first two skills follows the kind of question. Asking for the units or most recent value of a tag is a matter for `find-tags`, which locates datasets and tags and reports what they hold. Asking for the average of that tag, how long something was stopped, or how one period compares with another calls for `analyze-history`, which works on process history.

The third skill moves data the other way. `write-values` puts time-series values into the Timebase Historian, and its targets are tags that already exist. An operator's hand-taken reading and a computed result both fall within its range.